At a security operations center, the team lead watches analysts spend most of a shift investigating a single suspicious event, and asks whether AI could shorten that without drifting from what seasoned staff would conclude. A relevant case appears in Anthropic's December 9, 2025 article on how enterprises are building AI agents. According to Anthropic, the cybersecurity company eSentire compressed expert threat analysis from 5 hours to 7 minutes. On the question of quality, eSentire's AI-driven analysis aligned with its senior security experts 95% of the time. The lead can set both numbers side by side: one measures speed, and the other measures agreement with the company's most experienced people.